**Experienced with retries, new to EFS: which Create Workspace failures are safe to resend and which aren't?**

Branch on the error code. When an Admin API Create Workspace request includes a customer-owned bucket under Enterprise Frontier Safeguards (EFS, in beta), two codes call for opposite handling.

| Code | Does the workspace exist? | Action |
| --- | --- | --- |
| `authorization_check_unavailable` | No | Wait the number of seconds in the `Retry-After` header, then send the request again. |
| `workspace_created_incomplete` | Yes | Don't send the request again. |

A blanket retry rule handles the second code wrongly, because the workspace was already created even though the request reported a problem. Treat `workspace_created_incomplete` as a stop, and troubleshoot the workspace that now exists.